Audits and eDiscovery are the two uses Anthropic names for teams that need visibility into Claude usage across an organization without building separate logging infrastructure for every surface. Anthropic said on August 11, 2026 that it had closed a gap in that visibility: sessions from Claude Cowork and Claude Code now appear next to Claude chats. The tool that security and compliance teams rely on for this view, by Anthropic's account, is the Compliance API.